Yuki, a financial analyst, is stuck in a loop. She enters her company password to link her mail and files to Claude, approves the verification prompt, and lands on the Microsoft sign-in page again. Three attempts end the same way.

When Microsoft keeps asking a user to verify, or keeps sending them back to sign in, while they connect a work or school account to Claude's Microsoft 365 connector, a Conditional Access policy may be blocking the connection. The person to contact is the organization's Microsoft Entra admin. Yuki should describe the repeated verification and sign-in prompts, and ask the admin to look at whether Conditional Access is blocking the connection. The admin can consult the guidance titled "Conditional Access is blocking the connection."